A freelance designer needs to run a preview container, so the developer of a dependency-upgrade agent considers adding him to the `docker` group on the team's host. The same host runs the agent, which clones the company's private repositories.

That membership grants more than intended. When self-hosted Claude Managed Agents is deployed with Docker Compose, each session's `/workspace` files are kept in a volume on the Docker host. Everyone in the host's `docker` group can read those files, including clones of private repositories.

Old sessions count too. The files stay in the volume until the stack removes that volume, and a stopped stack removes no volumes. Shutting the stack down for the designer's visit would therefore leave the clones in place and readable. Giving him a different machine for the preview container keeps him out of that group.